"Who should I start this week: Okafor, Lind or Reyes?" A fantasy football advisor gives Claude one function for fetching a player's recent numbers. The developer's loop grabs the first lookup it finds in the response, runs it and replies immediately, so two players never get fetched.

The loop assumes one call per response, and the Claude API makes no such promise. Claude can request multiple tools in a single response, each appearing as its own `tool_use` block. The application should handle every one of those calls before continuing the conversation.

Delivery matters as well. All the results go back together in a single `user` message. For this question, the advisor runs three lookups, collects three `tool_result` entries, places them in one `user` message, and only then makes the next request. With async tools, a slow call's entry in that message is a running result, and its outcome follows later.